**MCP Apps widget errors and missing icons in Claude Desktop on 3P**

An MCP Apps widget that displays an error, alongside missing connector and site icons, can result from one administrator setting in a third-party (3P) Claude Desktop deployment. Hosted previews, spellcheck on Linux, and status from GitLab and Gerrit are cut off by the same switch. In the app it is "Block nonessential services", and the key is `disableNonessentialServices`, a boolean supported from version 1.2581.0 that is `false` by default.